Rolling back is harder than upgrading where reasoning is concerned. If a conversation returns to Claude Fable 5.1 or any other earlier-released model, the thinking blocks written by the newest Fable are unreadable there. Those blocks are also unusable in an account that neither produced them nor is linked to the producer. Upgrading works better: on the Claude API, and on Google Cloud Vertex AI where offered, older models' blocks can be read by Claude Fable 5.2 (`claude-fable-5-2`).